**Q: I'm new to the Claude Compliance API. Somebody on my team set up a webhook in Claude Code Security, and I'd like to see what URL it uses. Does the activity feed show that?**

Yes. Look for the `claude_code_security_webhook_created` activity in `GET /v1/compliance/activities`. It records that a Claude Code Security outbound webhook was created, and its required fields include `url` and `webhook_id`, the webhook's tagged ID. The required `actor` field identifies who or what created it.

The activity can also carry `scan_project_id`, the tagged ID of the scan project. That field is optional, and it is null for organization-wide webhooks, so a null value there is expected and doesn't signal a broken record.

```
GET /v1/compliance/activities?activity_types[]=claude_code_security_webhook_created
```